Your client cannot reverse a high-risk denial in the Claude Managed Agents beta. Once the server evaluates a tool call as high-risk and refuses it, the decision stands, and the session carries on. The agent learns of the refusal through a tool result flagged with `is_error` equal to `true`, whose text follows the pattern `Permission to use {tool_name} has been denied.` This is the deny outcome of the `auto` permission policy.